**Reference note: three `/config` toggles in Claude Code and the keys behind them**

Some Claude Code interface options can be changed from the `/config` menu as well as from a settings file. These three are Booleans that any settings file (user, project, local, or managed) can hold.

| `/config` row | Key | Default |
| :- | :- | :- |
| **Reduce motion** | `prefersReducedMotion` | `false` |
| **Prompt suggestions** | `promptSuggestionEnabled` | `true` |
| **Respect .gitignore in file picker** | `respectGitignore` | `true` |

**Reduce motion** concerns interface animations. When `prefersReducedMotion` is `true`, Claude Code reduces or turns off effects such as the spinner, shimmer, and flash. A value of `false` is the same as leaving the key unset, and the animations show.

**Prompt suggestions** governs the grayed-out predictions in the prompt input. Switching the row off, or setting `promptSuggestionEnabled` to `false`, hides them. The environment variable `CLAUDE_CODE_ENABLE_PROMPT_SUGGESTION` wins over the key for one session. The key has no effect on Amazon Bedrock, Google Cloud's Agent Platform, and Microsoft Foundry, or with telemetry turned off.

**Respect .gitignore in file picker** controls whether the `@` file picker leaves out files that match `.gitignore` patterns. The toggle stores `respectGitignore` in the global config file, `~/.claude.json`. Claude Code falls back to that stored value when no settings file sets the key, so an entry such as the following in `.claude/settings.json` applies in place of the toggle's value:

```json
{
  "respectGitignore": false
}
```